**Five colors of sticky note, three official outcomes**

On the office wall of an aquarium-monitoring startup, security checks are tracked with sticky notes in five colors, and no two developers agree on what orange means.

The Security posture page in claude.ai narrows the choice. An attestation there records how the organization stands on a security control, using one of three values: Completed, Accepted risk, or Failed. A developer moving off the wall maps each note to one of them.

Anthropic stores the value among the attestation's fields. The fields also include the control itself, when the attestation was made, any end date, and the account of the person who attested. That covers the initials and dates that people kept forgetting to write on the notes. A written answer, when one is saved, is stored as a separate part called the comment.